**Does `@browser` start with a logged-out browser?**

*Question:* My app's dashboard sits behind a login. I figured Claude's browser tasks run in a clean profile, so it would get stuck at the sign-in page. Is that how `@browser` works in the VS Code extension?

*Answer:* No. When you give Claude a task with `@browser` in the Claude Code VS Code extension, it opens new tabs for that task and shares your Chrome browser's login state. If you're already signed into the dashboard, Claude can access it. The same holds beyond your own app: any site you're already signed into in that browser is reachable by Claude. Check the Claude in Chrome prerequisites before your first `@browser` task.